**Signing in again on the host to resume a session**

Some failed resumes in a Claude Desktop SSH remote session need a fresh sign-in on the remote host itself. An example is the company sign-in behind the credential of a launcher, through which Claude Code is started on the host. Once signed in, the user selects **Try again**. This is the fix for the error that reads `Claude Code on <host> had no working credentials`.